Nobody told today's agent session how to boot the brewery's batch-tracking dashboard, so it digs through folders for a launch command, then reopens a charting question that was settled last week.

With the Claude memory tool, which persists files under `/memories` between sessions, the multisession development pattern puts three things in memory at the outset. A progress log tracks what has been done and what comes next. A feature checklist defines the scope of work. A reference points to any startup or initialization script that the project needs. Claude could write the reference with `create`:

```json
{
  "command": "create",
  "path": "/memories/startup.txt",
  "file_text": "Start the dashboard with scripts/init.sh\n"
}
```

A session that reads these files first gets the project state back without exploring the code base again or retracing earlier decisions.